Setting up meeting notifications for a volunteer choir's rehearsal tracker, a hobbyist programmer adds a new subscription and finds that Zoom first sends his endpoint a test it must pass. This is the URL validation challenge, required for new webhook subscriptions, and it arrives as the event `endpoint.url_validation`. The partner-built Zoom plugin in anthropics/knowledge-work-plugins handles it in its meeting-events example by replying with JSON holding two fields. `plainToken` echoes `req.body.payload.plainToken`, and `encryptedToken` is the HMAC-SHA256 hex digest of that plainToken, keyed with the webhook secret.

```javascript
function handleUrlValidation(req, res, webhookSecret) {
  const hashForValidation = crypto
    .createHmac('sha256', webhookSecret)
    .update(req.body.payload.plainToken)
    .digest('hex');

  return res.json({
    plainToken: req.body.payload.plainToken,
    encryptedToken: hashForValidation
  });
}
```

The endpoint calls this function before it checks any signature.